**Q: TLS handshake is failing on our MCP Tunnels gateway. Where should I look?**

Four checks apply to certificate errors in MCP Tunnels (private beta):

- **Expiry:** the server certificate has a 90-day validity, so confirm that it hasn't expired.
- **Name match:** the certificate's subject alternative name (SAN) must match `*.<tunnel-domain>`. For the domain `abcd1234.tunnel.anthropic.com`, that is `*.abcd1234.tunnel.anthropic.com`.
- **CA registration:** the certificate authority (CA) certificate must be registered with Anthropic via the API. Anthropic validates your CA certificate before connecting to your MCP Gateway.
- **File access, Docker Compose only:** the certificate files must be readable by UID 65532, the non-root user that the containers run as.